The Behavior Contract is section 5 of the Modernization Brief written by the code-modernization plugin's `modernize-brief` command. It lists the P0 rules from `BUSINESS_RULES.md`, meaning those the system's core purpose depends on or that are costly if wrong. They must be proven equivalent before any phase ships, and they become the regression suite. Any P0 rule below High confidence is flagged as a blocker needing SME (subject-matter expert) confirmation before its phase starts. For an uplift (same-stack version bump) with no rules file, the contract is `analysis/$system/BASELINE.md` and the result files it points to, which the new version must reproduce.